**Picking up an interrupted multi-agent run**

Suppose a long Claude Code job coordinating dozens of agents is stopped partway and you want to continue instead of starting over. Whether that works depends on where you continue: the session that launched the run can resume it, while opening a different, new session begins everything from the start. Stay in the original session if you want to keep the progress. This same-session rule governs stopped runs of dynamic workflows, the scripts Claude launches with the `Workflow` tool.